**When Anthropic asked small business owners what held them back from AI, what came up most? I'd guess cost.**

Data security was the answer Anthropic highlighted. In its fall release of Claude for Small Business, a set of connectors and ready-to-run workflows that put Claude inside the tools owners already use, Anthropic said that half the owners it surveyed on the spring Claude SMB Tour named data security as their biggest hesitation about using AI. That release brought the product to 43 workflows and added 27 new integrations. Anthropic followed the survey finding with an explanation of the product's controls: workflows that start in approval mode, existing software permissions that carry over, and no training on business data by default on Team and Enterprise plans.